# Troubleshooting: errors when retrying after a refusal in the beta Claude Messages API

These entries cover two body parameters of `POST /v1/messages`: `fallback_credit_token`, a code taken from a refusal's `stop_details` and passed on a retry, and `fallbacks`, a server-side retry on substitute models.

**The token object isn't accepted.** The form `{"token": "...", "mode": "..."}` requires `anthropic-beta: fallback-credit-2026-07-01`; without that header the field takes only a bare string. The `token` value must be 1 to 2048 characters. Wrapping a token without a `mode` changes nothing, because both that and the bare string select `strict`.

**A 400 says the token must be redeemed by continuing the partial response.** The token was minted partway through a server-tool loop with continuable partial content, so an exact-body retry can't redeem it. Retry with one appended `assistant` message.

**The appended `assistant` message is rejected.** Only one message may be added. It contains the partial text, with trailing whitespace removed from the final text block, and the paired server-tool blocks streamed before the refusal. This form isn't available when `output_format` is set or `tool_choice` is forced.

**A failing token stops the retry from being served.** That is `strict` mode, the default. With `best_effort`, a token-layer failure lets the retry proceed at normal price and reports the result in `usage.fallback_credit`.

```json
{"fallback_credit_token": {"token": "<token>", "mode": "best_effort"}}
```

**The request still fails under `best_effort`.** Two failures are hard in either mode: a malformed token, and sending `fallback_credit_token` together with `fallbacks`.

**A `fallbacks` list returns a 400.** Some models don't support fallbacks, and they reject a list of fallback models. Where it's supported, the opt-in list is tried in order after the requested model declines for policy reasons.